An HR business partner believes one department is overloaded, but proving it means waiting for an analyst to build a report. She assumes an AI agent would only make things faster. Larisa Cavallaro, an AI Automation Engineer at Zapier, described a larger effect in Anthropic's Q&A about Claude Cowork. Speed and scale, she said, were the most obvious shift, but the deeper change was access. She listed what that access meant for her: she could interact with layered data in ways she couldn't before, she could build clear visual reports in minutes without waiting on someone else, and she could actually make the case for something with evidence. These were Cavallaro's observations about her own work at Zapier.